Consider an application that counts a prompt's tokens first and sends the prompt to Claude afterward. The two requests have to agree on the model, since the number of tokens depends on which Claude model is counting. If the second request goes to `claude-opus-5-6`, the first one also specifies `claude-opus-5-6`. The place to set this is the `model` value in the Claude API's `count_tokens` request.